Marco, an account executive, has a meeting with a prospect tomorrow morning and wants a briefing first. He also knows that afterwards he will need to record what was agreed.

Both jobs belong to call-prep, a skill in the Common Room plugin for Claude, which is partner-built and published in Anthropic's knowledge-work-plugins repository. The skill prepares a seller for a customer or prospect call using Common Room signals, and it logs what came out of the call afterwards.

Marco starts it in plain language. Before the meeting he can say "prep me for my call with [company]", "prepare for a meeting with [company]" or "what should I know before talking to [company]". Afterwards he can say "log my call with [company]", "what came out of my call with [company]" or "update Common Room after my meeting". Any other call preparation or follow-up request also triggers the skill.